**Claude Code can log in with OAuth or an API key. Are those interchangeable, or is OAuth meant for someone specific?**

They serve different purposes. Claude Code authenticates with Anthropic's servers using either OAuth tokens or API keys, and OAuth is intended exclusively for purchasers of Claude subscription plans: Free, Pro, Max, Ultra, Team, and Enterprise. It is designed to support ordinary use of Claude Code and of Anthropic's other native applications. If you are a subscriber using Claude Code yourself, OAuth is the method made for you. Developers who build products or services on Claude's capabilities should use API key authentication instead, through Claude Console or a supported cloud provider.